You open the API keys page in the Claude Console to make a Developer API key, and **Create key** is disabled or absent, or a message says you lack permission. The possible fixes are a different role for you, adjusted key creation settings, or a service account key made for your workload. Each of these comes from the same person, an organization admin.